# Reviewer's checklist for Section 10.3, Confidentiality and Privacy

Use this list to confirm that a draft covers what the clinical-trial-protocol skill, from Anthropic's anthropics/life-sciences repository, asks for in Section 10.3.

**If it is a US study (HIPAA)**
- [ ] Participants sign a HIPAA Authorization for Protected Health Information (PHI).
- [ ] It covers research use and disclosure to the sponsor, to regulatory authorities and for safety reporting.
- [ ] It specifies the types of PHI, who may use or disclose it, the purpose, the expiration (or a statement that there is none) and the right to revoke.

**If there are EU participants or sites (General Data Protection Regulation, GDPR)**
- [ ] Sponsor and sites have a Data Processing Agreement.
- [ ] Participant rights are stated: access, rectification, erasure, portability and restriction of processing.
- [ ] The legal basis is participant consent and legal obligations.
- [ ] A retention period is specified, which per ICH-GCP is at least 2 years after last approval, or longer per regulations.
- [ ] A Data Protection Officer is appointed if required.

**Data protection**
- [ ] Each participant has a unique subject ID number.
- [ ] The study database holds no names, addresses, dates of birth (age only) or medical record numbers.
- [ ] Servers are encrypted and password-protected, and paper records are in locked cabinets.
- [ ] The site master log that ties IDs to identities is locked away separately.
- [ ] Routine encrypted transmissions to the sponsor carry no PHI.

**Breach plan**
- [ ] Reports go to the sponsor, the institutional review board and identifiable participants.
- [ ] Mitigation measures are implemented.
- [ ] The Office for Civil Rights (OCR) is notified for HIPAA, and the supervisory authority for GDPR.